The law-student plugin in Anthropic's claude-for-legal repository can work with four document storage services, Google Drive, SharePoint, Box and Dropbox, for saving outlines, flashcard decks and notes. A connector is optional. Its cold-start-interview skill states that "Every feature works with local file access alone." Where a feature would use a connector that is missing, it falls back to a manual alternative, such as pasting documents, and does not fail silently.